An 82% reduction in after-hours labor costs, with shift coverage held at 98%, is the result Anthropic's customer case study reports for one Enterprise Medicaid home care agency. The agency had been paying for a $300K-per-year on-call rotation, and it replaced that rotation at a fraction of the cost. What took over the work was Zingage, an AI agent platform for home-based care with Claude powering its reasoning.